A film-festival scheduling tool carries a hand-written line in its prompt: "Keep each Python run under a minute and a half." The developer added it after long loops over the screening-room tool were cut short.

Version `code_execution_20260521` of the Claude API's code execution tool delivers that information in its own tool description. It tells Claude about the 90-second wall-clock limit on each Python cell in programmatic tool calling, where sandbox code calls the request's other tools, so Claude can budget long-running cells.

```python
{"type": "code_execution_20260521", "name": "code_execution"}
```

The runtime is the same one `code_execution_20260120` uses; the description is the difference. Switching does not lengthen the limit, and an overlong cell still returns a non-zero `return_code` with `detection_timeout` in its output. On Claude Haiku 4.5, which lacks programmatic tool calling, both versions behave like `code_execution_20250825`.